**Worked example: porting a Python MCP agent to Java, PHP, C#, or Go**

A team has this Python definition for Claude Managed Agents (beta). It connects a Model Context Protocol (MCP) server, which supplies external tools to the agent.

```python
agent = client.beta.agents.create(
    name="GitHub Assistant",
    model="claude-opus-5-6",
    mcp_servers=[
        {"type": "url", "name": "github", "url": "https://api.githubcopilot.com/mcp/"},
    ],
    tools=[
        {"type": "agent_toolset_20260401"},
        {"type": "mcp_toolset", "mcp_server_name": "github"},
    ],
)
```

Moving it to another SDK means renaming fields. The table covers the two MCP fields in the code and two optional ones that control tool availability and approval.

| Python | Java and PHP | C# | Go |
| --- | --- | --- | --- |
| `mcp_servers` | `mcpServers` | `McpServers` | `MCPServers` |
| `mcp_server_name` | `mcpServerName` | `McpServerName` | `MCPServerName` |
| `default_config` | `defaultConfig` | `DefaultConfig` | `DefaultConfig` |
| `permission_policy` | `permissionPolicy` | `PermissionPolicy` | `PermissionPolicy` |

C# and Go differ in how they capitalize the acronym: C# writes `Mcp` and Go writes `MCP`.

The rules carry over unchanged. The server's name, `github`, still has to equal the value in the toolset's server name field, and it is still the name shown on MCP tool events in the session event stream. If the team adds more servers during the port, the ceiling is 20 per agent, each with a distinct name.

The built-in toolset on the first line of `tools` is a poor template for per-tool MCP settings. Its entries have a `type` field, while items in an MCP `configs` array have none, and the web settings of `web_search` and `web_fetch` don't extend to MCP tools.